Event listeners in a Zoom Video SDK app for Windows are registered at the very start, when the SDK client or context is initialized. Next the session token is generated or fetched from the backend. Joining the session and establishing media streams follow as the third step, and while the session is active the app handles participant, media and control events. The partner-built Zoom plugin in anthropics/knowledge-work-plugins records this four-step sequence in its Video SDK Windows runbook under "Confirm Lifecycle Order."